**Q: How do I control whether tool calls need approval in Claude Managed Agents? Is it just an on/off switch?**

It's more than a binary switch. The feature is called permission policies, and Claude Managed Agents has three policy types: `always_allow`, `always_ask` and `auto`. The `auto` type has three outcomes of its own, so code that uses it should account for all three.

Permission policies have per-tool config, so the choice can be made tool by tool. When you inspect events, the two fields related to permissions are `evaluated_permission` and `evaluation`. The three `auto` outcomes, along with policies on custom tools, are described at `https://platform.claude.com/docs/en/managed-agents/permission-policies.md`.